**Claude Code input shortcuts compared, versions 1.0.93 to 2.0.10**

Several keys in Claude Code, Anthropic's terminal coding tool, gained or changed their jobs across these releases. The table lists each one with the version that set the behavior.

| Input | Version | Behavior introduced |
|---|---|---|
| alt + v (Windows) | 1.0.93 | Pastes an image from the clipboard |
| Ctrl+O | 1.0.113 | Toggles the transcript |
| `/t` typed in a prompt | 1.0.115 | Temporarily disables thinking mode |
| Ctrl-R | 1.0.117 | Searches history for previous commands |
| Tab | 2.0.0 | Toggles thinking |
| Ctrl-G | 2.0.10 | Edits the prompt in the system's configured text editor |

Ctrl+R is the key whose meaning depends on the version. It toggled the transcript until 1.0.113 moved that job to Ctrl+O. Version 1.0.117 then assigned Ctrl-R to history search, recalling previous commands the way bash and zsh do, and the 2.0.0 release notes list that shortcut again.

The two thinking controls differ in how long they last. Typing `/t` was a temporary switch, while the Tab toggle was sticky across sessions.

Other changes to how input is given and accepted came in the same releases. Piped input in interactive mode was deprecated in 1.0.113. In 1.0.117, `sed` joined the commands that are allowed automatically in acceptEdits mode. Version 2.0.10 brought tab completion for shell commands in bash mode, a rewritten terminal renderer, and the option to turn MCP servers on or off by @mentioning them or through `/mcp`. That release also let PreToolUse hooks alter the inputs passed to a tool.